**Prompt review: four ways to question Benchling data through Claude**

The Benchling integration connects Claude to the Benchling R&D platform and lets the user choose to bring in public literature alongside internal data. Each of the four example prompts reviewed here joins a Benchling input to an external one.

**Cross-source comparison**
> Compare the IC50 results from my last two Benchling experiments with recent PubMed articles on AAV stability.

The internal side is tightly bounded: one measurement, IC50, from two experiments. The external side names a source, PubMed, and a topic, the stability of AAV (adeno-associated virus).

**Insight summarization**
> Summarize the key findings from Benchling experiments and highlight how they align with external literature trends.

Here the scope is wider. The request is for key findings and their fit with trends in the literature, not for a comparison of particular values.

**Recommendations**
> Based on our last three in vivo results in Benchling and recent FDA guidance, what should we test next?

This prompt looks forward. It supplies three in vivo results and recent FDA guidance as the basis, then asks Claude to suggest the next test.

**Portfolio insights**
> Aggregate results from our top five Benchling programs and highlight which ones are showing the strongest early efficacy signals compared with industry benchmarks.

The unit shifts from experiments to programs. Claude is asked to aggregate five of them and single out the strongest early efficacy signals relative to industry benchmarks.

Whichever prompt is used, the Benchling portion of the answer is limited by the access permissions already set in Benchling, so the aggregation covers only data the asker is allowed to see.